**Decision guide: which TestDino session tool fits the request?**

The testdino-sessions skill belongs to the TestDino plugin, which lives in the GitHub repository anthropics/claude-plugins-community. Its subject is exploratory testing sessions in TestDino, and it handles four kinds of request: browsing, inspecting, creating and updating. Each kind has its own tool, and the questions below separate them.

**Is the user looking for sessions that match some description?** That is a job for `list_sessions`. It can discover sessions along six lines: state, status, session type, assignee, release or tags. A request for the sessions tied to a given release, or those held by a given assignee, falls here.

**Does the user want the details of one particular session?** Then `get_session` is the tool. The `sessionId` parameter that identifies a session accepts an internal ID, and it equally accepts a counter-style ID such as `SES-12`.

**Is a new session needed?** Use `create_session`. If the new session carries `tags` or `linkedIssues`, both must be written as JSON arrays.

**Should an existing session change?** Use `update_session`. The format rule is the same as for creation: `tags` and `linkedIssues` have to be JSON arrays.

Tags therefore turn up in two roles. They are one of the six ways in which `list_sessions` finds sessions, and they are also a value set on a session when it is created or updated, which is where the JSON array requirement applies.